**Q: Weird one. In the Browser pane of Claude Desktop on third-party (3P), I can load a site and click around just fine, but Claude can't read the page or do anything on it. Our firewall is pretty strict. Related?**

It could well be. The built-in browser in Claude Desktop 3P runs a site safety check, and that check needs the host `releases.claude.com`. If the app can't complete a check, you get the behavior you describe: the user can keep browsing the site, but Claude can't read it or act on it.

Ask whoever runs your network to allow `releases.claude.com` through the firewall. Allowing that host is one of the standard steps for turning on the built-in browser, along with setting `builtinBrowserEnabled` to `true` and restarting the app.